Owen, who sells point-of-sale systems to cafés, notices that a prospect he emailed this morning lost points in his ranking. He wonders what goes into the numbers.

Anthropic's small-business plugin scores HubSpot leads with its lead-triage skill, which applies a four-dimension model set out in reference/hubspot-scoring.md:

- Engagement counts email replies, opens and site visits in HubSpot, from the last 30 days only.
- Company fit compares industry and employee count with the owner's ideal customer profile.
- Urgency looks at lead age, stage duration and keywords in notes.
- The recency penalty subtracts points if the last activity was less than 24 hours ago.

The fourth dimension explains Owen's prospect. A lead with activity inside the past 24 hours counts as already touched today, so the skill lowers its score. A reply from two months ago adds nothing to engagement.